Third-party models behind a custom `ANTHROPIC_BASE_URL` are one example of an active model that Claude Code does not recognize as a Claude model. For such models, version 2.1.251 changed the default trailer on commits so that it credits the tool by name. The condition is only that the active model be unrecognized, and the resulting line is `Co-Authored-By: Claude Code`.